**Managing scheduled work from a chat, and the version it needs**

With the user's approval of each step, Claude can create, change, run, or delete a scheduled task from a Chat conversation in Claude Desktop on third-party (3P), and it can also list the existing ones. A device where Claude can't create, run, or even list scheduled tasks in Chat may be on an older release. The version that brings these abilities is Claude Desktop 20.24353.0, and later versions have them too.